**We already have a CLAUDE.md and a pile of prompts. What are skills for, and how do I know when something deserves one?**

Anthropic's AI-native SDLC playbook describes skills as the way an organization makes its institutional knowledge operational. The instructions in a skill are explicit, kept under version control, applied broadly, and updated centrally when the policy changes. For deciding what qualifies, the playbook offers a rule of thumb with two halves. Write a skill for institutional knowledge that must be applied consistently. Don't write one for components that belong in CLAUDE.md, the file of conventions, commands and architecture Claude reads each session, or for those that belong in a prompt.